The `tools` array counts in the Claude API preserved-thinking check as a set. On models like Claude Mythos 5.2, reordering the array or adding `cache_control` markers leaves the compared prefix unchanged, so both are Tier 0 and need no fix. Changing which tools are in the set mid-conversation is a Tier 2 break that invalidates later `thinking` blocks. To add or withdraw a tool without editing the prefix, use `tool_addition` or `tool_removal` and leave the entry in `tools`.